A finance-minded team lead asks what one instruction, such as "refactor the billing module", cost from start to finish. His gateway logs group traffic by session, and splitting a session by timestamps fails once helpers run in the background.

Claude Code's `x-claude-code-prompt-id` gateway hint header groups a session's requests by prompt. It is a random UUID that identifies the user prompt a request serves. Requests serving one prompt share the value, including the turns of subagents, the helper agents which that prompt started. Summing requests with the same ID gives the total for the instruction.

Requests not attributed to a prompt omit the header, so his report needs a bucket for those. This header requires Claude Code v2.1.283 or later, and an LLM gateway at a custom base URL receives it only when `CLAUDE_CODE_GATEWAY_HINT_HEADERS=1` is set.